**Memo to a New Teammate: Where Preview Text Comes From in Claude Managed Agents**

Welcome aboard. You are taking over our agent console, which renders live previews from Claude Managed Agents (beta). A live preview is assistant text sent in `event_delta` events, after an `event_start`, while the model is still writing. Four points will save you some debugging.

First, think in connections. Sending `event_deltas[]` turns previews on for that one stream connection and changes nothing about the session. If a panel opens its own stream without the parameter, it will show finished, buffered events and never a delta, whatever the other panels requested.

Second, think in threads. A session can have a primary thread and child threads for subagents, and a connection previews just the thread it reads. The session-level stream previews the primary thread. When a panel did opt in and still sees no `event_start`, the turn happened on another thread. Find it with:

```
GET /v1/sessions/{sid}/threads
```

Third, open that thread's own stream, and opt in again there:

```
GET /v1/sessions/{sid}/threads/{tid}/stream?event_deltas%5B%5D=agent.message
```

Include the managed-agents beta header. The thread endpoints sit behind the beta, and omitting the header gives a 404 because, for that request, they do not exist. Each connection also needs an accumulator instance of its own.

Fourth, expect text and nothing more. Product will ask for a tool call or an MCP result that fills in progressively, and previews cannot supply it: tool use, tool results and MCP results are never previewed, and neither is activity from any thread other than the one being read.